A technical writer named Tom republishes a help page every few minutes and asks Claude Code to reread it after each edit. Claude keeps commenting on wording he has already fixed.

The cause is caching in WebFetch, the Claude Code tool that downloads web pages. It keeps each fetched page cached for `900000` milliseconds (15 minutes) by default. The environment variable `CLAUDE_CODE_WEBFETCH_CACHE_TTL_MS` changes that lifetime, so Tom can shorten it to one minute in `~/.claude/settings.json`:

```json
{
  "env": {
    "CLAUDE_CODE_WEBFETCH_CACHE_TTL_MS": "60000"
  }
}
```

He then needs to restart, since Claude Code reads this value once per launch and a change in a settings `env` block applies the next time `claude` starts. Setting `0` will not switch caching off. The variable takes plain digits only, and `0`, a decimal, or any other spelling keeps the 15-minute default.